Two support agents' worth of work runs at once at a bicycle retailer: a developer has started two sessions for the same customer, both able to write to one shared set of notes. His worry is that simultaneous saves could leave a garbled file.

The docker-memory demo in the anthropics/claude-quickstarts repository guards against this. Its containers run the Python SDK's `EnvironmentWorker`, which syncs a memory store (memory files held on the server) with a local directory. Every upload carries a `content_sha256` precondition. Because of it, two sessions that share a store merge cleanly when they write different files. When they race on the same file, the loser's push is dropped and the file is not corrupted. The cost is that the losing session's write does not reach the server. To try it, he runs `./start.sh` in two terminals, since one poller serves one session at a time.